**Avoiding NoSuchKey errors on TRES Finance download links**

A NoSuchKey error appears when a TRES Finance export link is opened too early, because an export still marked `IN_PROGRESS` has no file in S3 yet. The tres-cost-basis skill of the TRES Finance plugin for Claude Code marks this as critical and instructs Claude to hold back the `downloadUrl` until the status reads `"DONE"`. Claude is told to check roughly every 10 seconds, using the `report` query with the ordering `"-created_at"`:

```graphql
query Reports($limit: Int, $offset: Int) {
  report(limit: $limit, offset: $offset, ordering: "-created_at") {
    totalCount
    results {
      id
      name
      status
      downloadUrl
      createdAt
    }
  }
}
```